Prerequisites for MCP Tasks in Claude Managed Agents (beta) fall on both sides of the connection. An MCP Task is an MCP call that can last longer than the usual MCP tool time limit. On the session side, async tools are required. On the other side, the MCP server must support the MCP Tasks extension and protocol version `2026-07-28`, and both are necessary. With those in place, the MCP server determines which calls become MCP Tasks.